Killing a subprocess, aborting a CI build or cancelling a job on another system is something the Claude Messages API never does for a developer. With async tools, where a slow call is answered as `running` and its outcome is sent later, the application runs the work and the API reads a call's state only from the conversation. Cancelling a call early therefore takes two separate actions. The application halts the job in its own code, and it informs Claude that the call is over by writing a `tool_result` whose status is `failed`. That block alone leaves the job going.